**Q: I've installed the Zoom plugin for Claude and my Zoom App is misbehaving. Does the plugin have anything for troubleshooting the Zoom Apps SDK?**

It does. The Zoom plugin lives at `partner-built/zoom-plugin` in Anthropic's knowledge-work-plugins GitHub repository, and its `zoom-apps-sdk` skill contains a page called "Common Issues", at `troubleshooting/common-issues.md`, with quick diagnostics for Zoom Apps SDK problems. The page has four parts: a diagnostic table that matches symptoms to causes and solutions, a list of SDK error codes such as `PERMISSION_DENIED` and `NOT_CONFIGURED`, a diagnostic workflow that branches from "App doesn't work?", and runtime debug checks that log supported APIs and the client version. It also links to a debugging guide (`debugging.md`) and a migration guide (`migration.md`).